The Claude Developers Discord is a community server, reached at anthropic.com/discord, for connecting with other developers who use Claude Code, Anthropic's agentic coding tool. The README of the anthropics/claude-code repository invites users to join it and names three things to do there: get help, share feedback, and discuss projects with the community.